Enterprise Frontier Safeguards (EFS), in beta, is not a HIPAA-eligible service, and a Business Associate Agreement (BAA) does not cover it. Protected health information (PHI) must therefore not be sent to a workspace that uses EFS. On Claude Platform, accepting the terms grants EFS access only to organizations that don't process PHI, and this remains so when the company has a BAA with Anthropic.